A developer building a code-maintenance assistant wants large jobs to finish sooner, so his draft system prompt tells the agent to fan out every request to a crowd of agents. Many requests, however, are as small as explaining a single function.

His assistant uses dynamic workflows in Claude Managed Agents (beta), where the agent writes a workflow and starts a run of many agents. Each agent in a run consumes tokens, so the prompt should never say "always use a workflow run." It should name the tasks in the agent's domain that warrant a run, such as scanning a whole repository or checking many sources, and also the small tasks the agent handles alone. For this product, it could read:

```text
You maintain codebases. When you're asked to scan a whole repository, start a workflow run. Explain or fix a single function yourself, without a run.
```